The maker of an interactive fiction game wants to tell Claude, for a single reply, to describe a thunderstorm, and she doesn't want that instruction to keep shaping the scenes that follow or to keep costing tokens. Turn-scoped system messages, a Claude API beta announced on September 1, 2026, fit this need. She sets `clear_at` to `next_user_message` on the system message that holds the instruction. The message then renders for the current turn only. Afterward it stays in the conversation history at no token cost, so she has no need to remove it to avoid paying for it. The beta header for this feature is `mid-conversation-system-clear-at-2026-08-21`.